To report a failed async tool call in the Claude Messages API, put `status: "failed"` on the `tool_result` and leave `is_error` out. One block can't hold the two fields, whatever the value of `is_error`. SDK helpers can be the source of the extra field, in which case the block has to be constructed by hand. The block below is rejected despite the `false` value, and deleting the `is_error` line fixes it.

```json
{
  "type": "tool_result",
  "tool_use_id": "toolu_example",
  "status": "completed",
  "is_error": false,
  "content": "Done."
}
```

The API answers with the 400 error "`status` and `is_error` cannot be sent together".